**`content.type` is the switch for advisor responses (Python)**

`content.type` on an `advisor_tool_result` block tells code how to handle a consultation made through the Claude API's advisor tool (beta), in which the request's model consults a separate advisor model. The block's own type never varies by advisor model or outcome, so it only locates the block. This Python loop reads plaintext, keeps encrypted advice for replay, and inspects failures:

```python
for block in response.content:
    if block.type != "advisor_tool_result":
        continue
    payload = block.content
    if payload.type == "advisor_result":
        print(payload.text)
    elif payload.type == "advisor_redacted_result":
        pass  # encrypted_content is unreadable; replay the block next turn
    elif payload.type == "advisor_tool_result_error":
        print("consultation failed:", payload.error_code)
```